**Q: So I set up layouts with named placeholders in pptxgenjs, but my title landed in the top-left corner and my photo is tiny. What did I do wrong?**

Both symptoms are covered by the pptx skill in Anthropic's anthropics/skills repository. Placeholders are filled by name, with no position, size or color on the text:

```js
addSlide({ masterName, sectionTitle })
addText("…", { placeholder: "title" })
```

Check your spelling first, because mistakes fail silently. A misspelt `placeholder` produces a stray text box at 0,0, and a misspelt `masterName` gives you the blank layout. The photo is a separate matter. Only `title`, `body` and `chart` placeholders fill by name alone. `addImage({ placeholder })` takes the placeholder's x and y but not its size, so you get a 1" × 1" picture unless you also pass `w` and `h`.